**Q: Why would a C++/CLI wrapper store SDK objects as `void*` instead of their real types?**

It hides native types from managed headers. The Zoom plugin's UI Integration Guide for Zoom Video SDK Windows calls this Pattern 2, Opaque void* Pointers: the `.h` file declares `void*` members, and the `.cpp` file casts them back with `static_cast`. The guide's reasoning is that native SDK headers often have complex dependencies. Including them only in the `.cpp` file prevents header dependency leaks and compile errors in consuming C# projects.

```cpp
// In .h file - use void* to hide native types
void* m_pNativeSDK;     // Actually INativeSDK*
void* m_pNativeSession; // Actually INativeSession*

// In .cpp file - cast back to real types
INativeSDK* sdk = static_cast<INativeSDK*>(m_pNativeSDK);
```